**Adding Zed's Shift+Enter binding by hand**

Zed users sometimes have to put Claude Code's Shift+Enter keybinding into `keymap.json` manually. One case is a symlinked keymap. The others are failures during the automatic update: the file couldn't be read or parsed, no backup could be created, or the merged result couldn't be verified. After such a failure the keymap stays exactly as it was, and the block to add is printed by `/terminal-setup`, the Claude Code command that attempts the update.